Starting a fresh Claude conversation and asking a few different kinds of questions shows whether organization-wide guidance holds up across varied topics. Owners and Primary Owners on Team and Enterprise plans use this check after clicking "Save changes" on their organization instructions. Because an update may need up to an hour to take effect across Claude products, a test run right after saving might not reflect the new text yet.